During a recorded product demo, a terminal scrolls past the full Microsoft Entra token of a real-estate staging app's description writer. The app runs on Azure Kubernetes Service (AKS) and exchanges such tokens for Anthropic access tokens through the Claude API's Workload Identity Federation. The video is already public.

The action to take on Anthropic's end is to disable the federation rule, the resource that matches an Entra token's claims and maps it to an Anthropic service account.

How the rule is written matters as well. Matching tightly on `oid`, the managed identity's object ID, limits which identities can exchange a token:

```json
"match": {
  "audience": "<APP_ID>",
  "claims": {
    "oid": "9f8e7d6c-1a2b-3c4d-5e6f-...",
    "tid": "<TENANT_ID>"
  }
}
```

The team should also review the issuer's `max_jwt_lifetime_seconds`: the longer the accepted lifetime, the longer a leaked Entra token can be exchanged.